The web backend of a fleet-maintenance product already proves its identity when mechanics log in with Claude. A separate authorization server on Google Cloud handles the product's connector, and that server has never had to identify itself as the product's app.

For sign-up from a connector (signing in with Claude, in beta), it does have to when the OAuth app in the Claude Console is a confidential client. The authorization server then needs a way to authenticate as the app. Options include a client secret, or client assertions from AWS, Google Cloud, or Kubernetes.

Picking a method is half the work. The app's client authentication must also be set up so that it accepts the authorization server too, alongside the web backend. The team chooses client assertions from Google Cloud and updates the app's client authentication to match.